**Tool inventory audit: sorting an agent's tools by running time**

A team that runs a release agent on `claude-opus-5-6` through the Claude Messages API reviews its custom tools to see where async tools would pay off. With async tools, the application answers a slow call at once with a `tool_result` whose `status` is `"running"` and supplies the outcome later in another `tool_result` for that call.

| Tool | Typical duration | Verdict |
| --- | --- | --- |
| `read_file` | under a second | ordinary result |
| `search_tickets` | a few seconds | ordinary result |
| `build_package` | minutes | async |
| `submit_remote_job` | minutes, on another system | async |

**Why the slow tools qualify.** Under ordinary results, a turn in which Claude calls both `read_file` and `build_package` yields nothing to Claude until the build returns, even though the file was read long before. After a running result for the build, Claude is free to use the team's other tools, which the application answers in the usual way. It can also give the user a status report or respond to the user's next message.

**Why the quick tools don't.** A result that is sent later usually costs one more request and one more response. For a call that is done in seconds, the ordinary result is simpler.

**What the verdict changes.** The names, descriptions and input schemas of all four tools stay as they are. A tool's definition carries no async marker: a call becomes async when the application answers it with a running result. The audit therefore assigns the work to the code that builds `tool_result` blocks, plus one new entry in `tools` for the wait tool, `{ "type": "wait_20261101", "name": "wait" }`.